Every Friday, Owen pastes his conversation with Claude into a text file so that he can explain the half-finished migration again on Monday. The Claude Code VS Code extension already saves each conversation as a session, which lets him come back to a task or work on several side by side.

To pick up where he stopped, Owen clicks the **Session history** button at the top of the chat panel. His past conversations appear, and clicking one resumes it. If he doesn't see that button, he clicks the Claude icon in VS Code's Activity Bar to open the sessions list, which shows past and running conversations for the folder he has open. By default, Claude Code deletes sessions after 30 days.